**Q: Claude Code says my context is full. Does that mean I hit my plan's limit and need to wait for a reset?**

No, those are two different things. A usage limit concerns how much your plan lets you use. The context window is the maximum amount of text the model can consider at once, and you can free it up immediately with one of two Claude Code commands.

Run `/compact` to keep going on the same task: it summarizes the history and frees up context. Run `/clear` if you no longer need the older history: it starts a fresh conversation while project memory stays, meaning your `CLAUDE.md` and project files remain available. Be careful with `/clear`, because it cannot be undone.